Looking up identifiers in the container registry felt natural to a DevOps contractor for a fitness app. She copied what she found there, the signature check passed, and she nearly deployed the update to Claude's link with the class booking system without knowing which version she held.

A passing check doesn't identify the version of an MCP tunnel release for Claude Enterprise, because older signed releases pass it too. The chart version and the three digests (for the chart, `tunnel-gateway` and `tunnel-client`) must come from the MCP tunnel releases page, not from the registry. Each digest starts with `sha256:`.

She replaces the placeholders with those values in the cosign verification command and in every later upgrade step. The same releases page gives the new value for `--certificate-identity-regexp` if the signing identity changes.